**Briefing: CodeRabbit's agent orchestration webinar**

*The session.* "Plan First, Ship Faster: How CodeRabbit Built Agent Orchestration on Claude" is a webinar that claude.com offers on demand. David Loker, VP of AI at CodeRabbit, shows how the company's orchestration system works and what builders can learn from its architecture. Two featured speakers from Anthropic are listed alongside him: Brittney Tong of Growth GTM and Ethan Dixon of Applied AI.

*The finding behind it.* The webinar's page reports what CodeRabbit saw firsthand across millions of code reviews. AI-generated code produced 1.7x more issues than code written by humans. Most of those issues traced back to misalignment, which here means a gap between what the developer meant and what the agent built. Both points are CodeRabbit's observations from its own reviews, as the page describes them.

*The response.* CodeRabbit built an orchestration layer on Claude to solve that misalignment. The layer moves the hard decisions upstream, so they are made earlier in the work, ahead of execution. It takes vague requirements and turns them into structured, reviewable plans, and it does so before coding agents start executing.

*How the parts fit.* The finding located most of the issues in the gap between intent and output, and the orchestration layer works at the point where intent is first written down as a plan. Loker's session covers that system and its architecture.